**Portability note: which parts of an EFS plan depend on where Claude runs**

An invoice-tagging product gives its users no way to send open-ended prompts and receive open-ended output, and its vendor plans to hold the key and bucket for Enterprise Frontier Safeguards (EFS), the feature that stores safety data in a bucket held by the vendor or a customer. The vendor is comparing hosting options. EFS for customer traffic is in beta and limited to select models, and two things change with the hosting choice.

**The no-check path.** On Claude Platform, this vendor runs no customer eligibility check and uses a single user profile, the API record that identifies its requests, for the entire application. That permission doesn't carry over automatically to a cloud platform. There the vendor must ask its account team first, and Claude Platform on AWS belongs in the cloud category despite its name.

**The setup instructions.** The main steps in the guide for platforms assume Claude Platform. Elsewhere, the starting point differs:

| Where Claude runs | What to follow |
| --- | --- |
| Claude Platform on AWS | "Setup on other platforms" |
| Claude Models on Google Cloud (Anthropic managed) | "Setup on other platforms" |
| Amazon Bedrock | "Offer Enterprise Frontier Safeguards on Amazon Bedrock" |
| Claude Models on Google Cloud (Google managed) | The Google Cloud setup steps for platforms |
| Any other platform where EFS can be offered | Contact the cloud provider's account team |

Model coverage also varies. Amazon Bedrock (bedrock-runtime) and the Google managed option support Claude Fable 5.2, Claude Fable 5.1 and Claude Fable 5.